Before applying a speed-up to a Claude API application, an agent needs to know what the change is, whether it suits the workload and what it puts at risk. It also needs the docs page to fetch, because in the claude-api skill's `latency-optimize` workflow, facts that can change, such as availability, parameters, headers, limits and prices, come from a page fetched in the session. The workflow calls each such change a lever and gives these four points for every one in `shared/latency-optimization/levers.md`.